**Overheard in onboarding: a new hire learns the Linked billing handshake**

Priya joined a team that sells a contract-drafting tool and offers Linked billing, the Claude Platform OAuth feature (in beta) that lets a customer pay for Claude usage through its own Claude organization. Her mentor, Tomas, walked her through the linking flow.

**Priya:** How many systems take part when a customer links?

**Tomas:** Three. The customer's browser, our back end, and `auth.claude.com`. That last one serves Claude's approval page and also answers the code exchange. The pattern is OAuth's authorization code flow with PKCE.

**Priya:** So the "Link your Claude organization" button points straight at Claude?

**Tomas:** The click comes to our back end first, and we redirect the browser to the approval page. The person signs in there and approves our app, which they can do only with the Admin or Billing role in their organization. Then `auth.claude.com` redirects the browser back, and the browser hands us a one-time code.

**Priya:** Does the browser trade that code for tokens?

**Tomas:** No, the browser only delivers it. Our back end sends the code to `auth.claude.com` and gets two things in return: OAuth tokens and the connection ID.

**Priya:** What is the connection?

**Tomas:** It's the tie between their Claude organization and our OAuth app, meaning our product's registration with Anthropic. A single approval creates it, so they don't approve again for each request. It stays in place until they end it or we do.

**Priya:** Can I treat all of this as fixed?

**Tomas:** Not during the beta. Endpoints, parameters, and behavior can still change.